A gray `↯` icon in Claude Code signals a cooldown, during which requests run at standard speed and are charged at standard pricing. No action is needed to get the higher speed back, as it returns automatically once the cooldown is over. To turn it off by hand instead, run `/fast` again. The cause of the gray icon is the fast mode rate limit, which is distinct from the limits on standard speed.